**History and attached JSON on a Jira Cloud issue**

Arbitrary JSON can be attached to a Jira Cloud issue as an entity property. A single property is handled with GET, PUT or DELETE at `/rest/api/3/issue/{keyOrId}/properties/{key}`, and `GET /rest/api/3/issue/{keyOrId}/properties` lists them. An issue's history is available in two ways: through `expand=changelog`, or in pages from `GET /rest/api/3/issue/{keyOrId}/changelog`. For the issue itself, with the parameters `fields`, `expand` and `properties`, the `jira-api` skill of Anthropic's Jira plugin (anthropics/claude-tag-plugins) gives `GET /rest/api/3/issue/{keyOrId}`.